Code quality, performance, test coverage, documentation accuracy and security are the areas named by the five subagents that take part in a pull request review in anthropics/claude-code-action. In the order listed, those subagents are code-quality-reviewer, performance-reviewer, test-coverage-reviewer, documentation-accuracy-reviewer and security-code-reviewer. Claude is directed to use all five by the repository's `review-pr` command, whose file is `.claude/commands/review-pr.md` and whose description is "Review a pull request".